The records team at a state archive has built a package that extends Claude for cataloging work. So far the team lead has been emailing the file around and asking each colleague to install it, and several reply that Claude Desktop gives them no way to do so.

With Claude for Government, an administrator can hand it out centrally through the **Plugins** setting, which holds plugin packages that administrators upload and deliver to members in Claude Desktop. A tenant administrator or organization owner opens the **Config** page in the admin portal, selects **Integrations**, and uploads the package under **Plugins**. No plugins are delivered by default, and the setting applies only to Claude Desktop. The emailed file was a dead end because uploading plugin files as a member depends on a different switch, **Let members add their own plugins**, which is off by default.